**The supplier-selection skill in Anthropic's StockPilot workshop**

StockPilot is an inventory-management agent for an outdoor-gear retailer, used as the teaching case in Workshop W5 of Code with Claude 2026. One of its skills, `supplier-selection`, is a SKILL.md file at `agent-decomposition/.claude/skills/supplier-selection/` in Anthropic's GitHub repository anthropics/cwc-workshops. The workshop materials are not maintained and do not accept contributions.

The file opens with a description that states its subject and the occasions for loading it: "How to rank and pick a supplier for a SKU. Load this whenever a task involves choosing a supplier, comparing quotes, or creating a purchase order." A SKU is an individual product identifier, such as `SKU-0057`.

The skill's guiding position is that "Ranking suppliers is arithmetic, not judgment." From that it derives a firm instruction: Claude should write a short Python script and run it through code execution. Three habits are ruled out. Claude should not reason about the ranking in prose, should not call a tool once per supplier, and should not compare quotes by describing them.

Some knowledge cannot come from the script's inputs, so the skill also carries a table of supplier-specific overrides for the workshop's simulated suppliers. These are quirks absent from the catalog data, including holiday closures, unlisted price breaks, strictly enforced minimum order quantities and unreliable lead times. SUP-04 Sierra Outfitters, for instance, has an unlisted 3% price break at 250+ units. Claude is told to apply the overrides after the score is computed, and to say so in the rationale if one of them changes the pick.